# What each connector contributes to 1099 prep in tax-season-organizer

The `tax-season-organizer` skill, part of Anthropic's small-business plugin, has two US federal tax modes: a quarterly estimated tax calculation and year-end 1099 prep. For the second, it directs Claude to gather payments for services made in the tax year, leaving aside goods, refunds and internal transfers. The connected tools differ widely in what they can supply.

| Tool | What it offers | Handling in 1099 prep |
|---|---|---|
| QuickBooks | May return only category-level totals, with no payee breakdown | Try the live connector, then ask for a Transaction List by Vendor export if payees are missing |
| Xero | Profit and loss (P&L) report, bills and payments by contact, and a 1099 report summary for US organisations | The summary gives the expected 1099-prep output in a single read |
| MYOB | P&L only, read-only, three financial years of history | No contractor or vendor payee detail, so it plays no part |
| PayPal | "Goods & Services" payments sent | Flag separately, since PayPal issues its own 1099-K to contractors above the threshold |
| Stripe | Transfers and payouts to external parties | Same 1099-K caveat as PayPal |
| Square | No payments to external parties through the connector | Name it as contributing nothing |

Square is empty for two reasons: its payouts go to the owner's own bank, and contractor pay lives in Square Payroll, which the connector does not reach. The skill wants it listed as a source with nothing to add instead of silently omitted.

PayPal and Stripe payments are set apart so that the accountant can decide whether a 1099-NEC is needed in addition to the processor's 1099-K. Xero and MYOB both serve the quarterly estimate through their P&L, but of the two only Xero helps build the payee list.